**Picking up an earlier Claude Code conversation from the shell**

A developer who closed Claude Code and wants to carry on with the latest conversation from the directory they are in can do so with the continue flag:

```bash
claude -c
```

Returning to a previous conversation more generally is the job of the resume flag:

```bash
claude -r
```

In short, the newest conversation in the current directory corresponds to `claude -c`, and resuming a previous one corresponds to `claude -r`.